**Q: I allowlisted `mcp__ide__executeCode` in our `PreToolUse` hook, yet VS Code still asks me to Execute or Cancel. Did the allowlist fail?**

That prompt doesn't mean the allowlist failed. In Claude Code, `mcp__ide__executeCode` is the `ide` MCP server's tool for running Python in the active Jupyter notebook's kernel, and its Quick Pick confirmation in VS Code is separate from `PreToolUse` hooks.

The two controls do different jobs. An allowlist entry for `mcp__ide__executeCode` lets Claude propose running a cell. The Quick Pick menu inside VS Code is what lets the cell actually run. You'll see the menu on each call, and nothing runs if you cancel or press `Esc`.